**Interview question: "Your Claude API agent has ten huge log dumps in its history. How do you shrink it?"**

A strong candidate asks first whether the target model runs the preserved-thinking check. That check compares the conversation as sent, so the place where a trim happens matters: server-side context editing and compaction are not edits, while an identical trim in client code is.

**For a model without the check,** client-side pruning works. The candidate should wait for a natural boundary, such as the end of a debugging phase, and collapse the dumps into one-line extracts there. Between prunes the message array stays byte-identical. Each prune then costs a single cold miss on the prompt cache, whereas constant small rewrites would miss on every turn.

**For a model with the check,** that same prune invalidates every thinking block after the rewritten turn, and Anthropic's preserved-thinking migration guide lists no workaround. The good answer moves the work earlier or onto the server. Tool results and images get sized before the first request that carries them, and later clearing goes through context editing or compaction.

**Follow-up: "Is anything left for the client on such a model?"** Two moves stay valid:

- Replace the history with one summary message that replays nothing earlier.
- Prune, then drop every thinking block that comes later, accepting that the reasoning in those blocks is lost.

A weak answer proposes truncating old logs on every turn without asking about the model. That approach defeats caching, and on models with the check it also leaves invalid thinking blocks.